# Briefing for IT and risk leaders: control points in a Claude rollout

**Context.** Anthropic's guide "Claude for the financial industry" sets out a Claude adoption roadmap. It reports that most successful rollouts move through three phases, mapped in Anthropic's recommended adoption playbook: a team lays the foundation for a pilot program, runs the pilot, and then scales out to the rest of the organization. Each phase includes something that bears on control.

**Foundation.** Enterprise controls need to be configured here, namely SSO, SCIM, audit logs and custom data retention. The roadmap says to scope governance in parallel, so model risk management, SEC/FINRA alignment and data-privacy review for GDPR/CCPA should run alongside access setup. A security review is also listed among the actions for this phase.

**Pilot.** In most pilots the product surfaces come online in a particular order. Skills and plugins lead because they are low-risk and high-reuse. The Microsoft 365 add-ins for Excel, PowerPoint, Word and Outlook come second. Claude Cowork tends to enter at the back end of the pilot, when the team is ready to leave single-document work for project-level work that spans files and apps.

**Scale.** Anthropic's recommendation is to provision plugins at the admin level instead of letting individuals install them ad hoc. Admin-provisioned plugins provide:
- consistency across teams,
- security controls from the first user, and
- a single place to push updates when a workflow is improved.